**Why Claude Desktop was closed after a break**

A Windows user who steps away and returns to find Claude Desktop closed may be seeing a normal update install. With an update downloaded, the app waits for a 10-minute stretch with no task running and no Claude window in use, and for any export or import a person began to complete. Then it restarts. Macs bring the app back automatically, but Windows may not, so someone has to launch it. This is how Claude Desktop's auto-update installs a downloaded version.